Claude Desktop v1.49585.0, released on 2026-09-08, updated the app runtime to Electron 44, which corresponds to Chromium 152. The release also set a minimum operating system for Mac users: macOS 13 Ventura or later became required. Both points were listed among the General changes to the desktop app.